Two developers at the same startup compare experiences with Claude Code. Raj finds his sessions frustrating and full of redirection, while Elena's go smoothly. Raj opens Claude Code in a repository that tells it nothing about itself, and Elena's repository contains a short file describing the project.

The gap between a frustrating session and a productive one often comes down to context, and the CLAUDE.md file is how a user supplies it. CLAUDE.md is a Markdown file in the project root that Claude Code reads automatically every time a session starts. Raj does not need a long document on day one. He begins with three things: his stack, his preferences and his commands, such as `pnpm dev` and `pnpm test`. He then builds the file up as he goes.